**Incident write-up: a cleanup job that listed too much (Claude Managed Agents, Files API, TypeScript SDK)**

**Intent.** In this illustrative case, a nightly job was meant to remove a Claude Managed Agents session's output files once they had been copied elsewhere. It listed files, then called `client.beta.files.delete(id)` on each one.

**What the dry run showed.** The candidates for deletion included spreadsheets that other teams had uploaded as session inputs. Nothing had been removed, because the delete step was disabled for the trial.

**Cause.** The job sent `GET /v1/files` with no `scope_id`. An unfiltered List call is not tied to any session's outputs. It returns all files uploaded to the account.

**Fix.** The listing now passes the session's `scope_id` filter together with the Managed Agents beta:

```ts
const outputs = await client.beta.files.list({
  scope_id,
  betas: ["managed-agents-2026-04-01"],
});
```

Here `scope_id` identifies the session. The call maps to `GET /v1/files?scope_id=...` and returns the files that session wrote to `/mnt/session/outputs/`.

**Follow-up.** The dry run now calls `client.beta.files.retrieveMetadata(id)` for each candidate and prints the result, so a person can inspect the list. One helper in the job built raw HTTP requests, and it needed care at this point. Metadata lookup and removal both use `/v1/files/{id}`, where `GET` returns the metadata and `DELETE` removes the file. A wrong method in that helper would have turned an inspection into a deletion.

The team replaced the helper with SDK methods. All five Files API operations are available under `client.beta.files`: `upload`, `list`, `retrieveMetadata`, `download` and `delete`.